**How to open the Claude Console for Claude Models on Google Cloud (Anthropic managed)**

Setting up Claude Models on Google Cloud (Anthropic managed) creates an Anthropic organization for your Google Cloud project. You reach that organization from the Google Cloud console, because signing in to it with an email address is not possible.

1. Confirm that you hold `roles/claude.admin` on the project. Access to the Claude Console is governed by Google Cloud IAM, and the other two predefined roles, `roles/claude.viewer` and `roles/claude.user`, do not let you in.
2. Go to the Claude page in the Google Cloud console and click **Open Claude Console**.
3. If Google presents a consent screen asking you to allow the Claude Console, pick the same Google account that you use in the Google Cloud console.
4. Look for a checkbox labeled **See, create, edit, and delete your Anthropic-managed Claude Platform resources**. When it appears, select it and then click **Continue**.

Skipping the checkbox in step 4 has a visible result: the Claude Console fails to connect and asks you to try again. On the next attempt, select the box before continuing.

Steps 3 and 4 do not happen for everyone. The screen is something Google might show, and people who sign in with Workforce Identity Federation never get it. It also has no bearing on programs you write. Your own API and SDK calls are not subject to this consent, which concerns the Claude Console only.